**When should the crossword builder learn to hold on?**

Most sessions in a crossword-construction app never need the slow grid filler, so the developer plans to give Claude the ability to pause only at the moment a fill begins. The app runs on the Claude Messages API with prompt caching and a large cached word list.

With async tools, that ability is the wait tool, and it is an entry in `tools`. Adding it partway through a conversation changes `tools`, which invalidates the prompt cache. On models with preserved thinking, adding or editing the wait tool entry can also fail the prefix check, with an outcome that depends on the model. The fix is to declare the wait tool on the first request of every session, including sessions that may never start a fill, so that `tools` doesn't have to change for it later.